While building a homework-help service, a developer plans three helpers around refusal retries: one to look up whether a credit is still valid, one to cancel unused credits, and one to count the retry's tokens beforehand.

The first two have nothing to call. The credit is a fallback credit token, returned in `stop_details.fallback_credit_token` under a Claude API beta such as `fallback-credit-2026-07-01`, and it lets a retry on another model avoid paying to cache the conversation twice. Outside message threads the token is stateless, so the API keeps no record of it. No endpoint reads a token, and none revokes one. His service can note the refusal time itself, since a token lives 5 minutes from the refusal.

The third helper needs one adjustment: token counting rejects the `fallback_credit_token` field, so he must leave that field out of the counting request.